A team that has not built any subagents yet should start with one loop and add tools and skills as testing shows a need for them. This advice comes from the README of Anthropic's single agent loop kit, which lists having no subagents as one of the cases where the kit is not needed. The README points such teams to one file in the repository, `reference_loop/loop.py`, the kit's small single agent loop.